A trainee's draft on last quarter's results has grown past twenty pages, and he asks his mentor whether that is normal. According to the earnings-analysis skill in the earnings-reviewer plugin of Anthropic's financial-services repository, it is well beyond the format. An earnings update, the post-results report on a company already under coverage, runs 8-12 pages and 3,000-5,000 words, with 1-3 summary tables and 8-12 figures.

Larger dimensions belong to the initiation report, which covers the complete company. The skill puts that document at 30-50 pages and 10,000-15,000 words, with 12-20 comprehensive tables and 25-35 figures. The update can stay short because its readers are assumed to have seen the initiation report. The trainee's fix is to cut to key metrics and leave out the full P&L, cash flow and balance sheet.